An AI tutor that students feel comfortable engaging with has to sound friendly and natural, "not like a robot," according to Esan Durrani, who co-founded and leads StudyFetch. That requirement for the Spark.E tutor shaped the company's choice of model, along with the need to process large volumes of educational content. Durrani's team judged that one option "sounded much more human than other AI models," and StudyFetch built on it from the beginning. That option was Claude.